**Troubleshooting: List RBAC Groups returns fewer groups than expected**

*Symptom.* A call to `GET /v1/organizations/rbac_groups` on the Claude API returns 20 groups, but the Claude Enterprise tenant has more.

*Likely cause.* The List RBAC Groups endpoint returns results in pages. The page size comes from the optional `limit` query parameter, and when a request omits `limit`, the endpoint uses `20`. A tenant with more than 20 RBAC Groups therefore needs either a larger page or additional requests.

*Check the response.* Three fields sit at the top level of the reply: `data`, holding an array of `RBACGroup` objects; `has_more`, a boolean; and `next_page`, a string or null. A script that reads only `data` misses the paging information. If `has_more` is true, further results remain in the requested page direction.

*Fix 1: raise the page size.* Set `limit` to a higher number. The allowed range runs from `1` to `1000`, so `limit=1000` is the largest page available.

*Fix 2: follow the token.* Take the value of `next_page` from the response and send it as the optional `page` query parameter on the following request. That request retrieves the next page of data. This approach still matters with `limit=1000`, since a page cannot hold more than 1000 items.

*If the endpoint is not usable at all.* Confirm the organization's plan. The RBAC Groups API, including this list endpoint, is offered to Claude Enterprise organizations only.